Emergency unblinding, dosing decisions and SAE (serious adverse event) causality review go to a medical monitor where a trial has one, and so does stopping rule evaluation when no data and safety monitoring board exists. Randomization schedules, sample size validation, the statistical analysis plan and any planned interim analyses belong to the biostatistician. Authorship and publication choices, study oversight and protocol amendments rest with a steering committee, if applicable, of principal investigator, sponsor, key opinion leaders and biostatistician. This division of duties is Section 10.5 in the clinical-trial-protocol skill from Anthropic's anthropics/healthcare repository.